**A user says Claude blocked their prompt yesterday. Can I connect that to the decision our own security server logged?**

Yes, if Inference hooks issued the denial. Inference hooks is the Claude Enterprise feature in which your AI security server returns an allow or deny verdict before Claude processes a request. Denials are recorded in your organization's Activity Feed, and each denial record carries identifiers that let you join it to the matching record in your own system.

Besides denials, the feed records configuration changes, circuit breaker trips, and requests that proceeded without inspection because no verdict could be obtained. That last kind appears only while **Enforce verdicts** is on and **Mode** is **Allow the request**.